After an evening of work, Gareth asks Claude Code to roll some dice with his updated MCP server. The rolls come back as text, with no drawn dice and no **Roll again** button, and he starts hunting for a bug in his HTML.

The missing display doesn't show a fault in his code. Gareth built an MCP App, interactive UI that an MCP server renders inside a Claude conversation, and rendering it requires a host that supports MCP Apps, such as the Claude desktop app. Claude Code calls the tool as text and shows no UI.

To see the dice, he can give the server a public HTTPS URL or expose it through a tunnel, add it by URL as a custom connector, turn the connector on in a chat, and ask Claude to roll dice. He should add authentication before hosting the quickstart server for other people.